Planning ahead, a developer on an event-ticketing platform lists a venue-calendar server in her agent's definition, intending to turn on its tools next quarter. The request to create the agent is refused.

Claude Managed Agents (beta) requires the two halves of its MCP connector configuration to pair up. Each Model Context Protocol (MCP) server in `mcp_servers` has to be referenced by an `mcp_toolset` in `tools`, and each `mcp_toolset` has to point at a declared server. An unreferenced server gets the definition rejected, and so does a dangling toolset. She can drop the server for now or add its partner, as in these Python arguments to `client.beta.agents.create`:

```python
mcp_servers=[
    {"type": "url", "name": "calendar", "url": "https://mcp.example.com/calendar"},
],
tools=[
    {"type": "mcp_toolset", "mcp_server_name": "calendar"},
],
```

The `mcp_server_name` value must match the server's `name`.